Creating, reading, updating, listing and archiving an organization's service accounts from Go all happen under the path `/v1/organizations/service_accounts`. The Anthropic Go SDK groups these operations in the beta service `client.Beta.Organization.ServiceAccounts`, as `New`, `Get`, `Update`, `List` and `Archive`. Four of them, every one except `List`, hand back an `*anthropic.BetaServiceAccount`. In these calls `client` is the SDK client, `ctx` is a `context.Context`, `serviceAccountID` is a string, and the last argument is each method's own params type.

```go
sa, err := client.Beta.Organization.ServiceAccounts.New(ctx, newParams)
sa, err = client.Beta.Organization.ServiceAccounts.Get(ctx, serviceAccountID, getParams)
sa, err = client.Beta.Organization.ServiceAccounts.Update(ctx, serviceAccountID, updateParams)
sa, err = client.Beta.Organization.ServiceAccounts.Archive(ctx, serviceAccountID, archiveParams)
page, err := client.Beta.Organization.ServiceAccounts.List(ctx, listParams)
```